**When a saved Fable 5.1 pick in Claude Code changes to `fable`**

A user who had saved Fable 5.1 as a model pick in Claude Code could find it set to `fable` after version 2.1.321 of November 9, 2026. On Pro and Max plans the move happened immediately. On Team and Enterprise plans it waited until the organization allowed it. Anyone who prefers to keep working with Fable 5.1 can return to it by naming its model ID in the `/model` command:

```
/model claude-fable-5-1
```